**Reaching shared folders from a worker**

Lena, a data engineer, runs a worker with Anthropic's `ant` CLI. Its file tools need reference data kept outside the working directory. She symlinked the folder in, and the path was refused.

The `--allowed-root` flag fits. Version 2.21.0 (2026-12-16) added it to `ant beta:worker poll` and `ant beta:worker run`. The `read`, `write`, `edit`, `glob` and `grep` tools can use each directory named with it, as well as `--workdir` and the session's memory stores. It takes an absolute path and is repeated for more directories:

```sh
ant beta:worker poll --workdir /srv/work \
  --allowed-root /data/reference \
  --allowed-root /data/output
```

A path that leads out of these directories, through `..` or a symlink, is still refused. Because `write` and `edit` are included, the named directories can be changed as well as read. Without the flag, nothing changes.